Following the Claude Managed Agents (beta) quickstart as written puts the agent's bash commands and file writes in a sandbox that Anthropic manages, because the environment's config, shown in Python below, asks for the cloud type. An environment is the configuration for where sessions run, and it has a second option. Developers who want those tools running on infrastructure of their own use a self-hosted sandbox.

```python
config = {
    "type": "cloud",
    "networking": {"type": "limited", "allow_package_managers": True},
}
```